**Q: A colleague handed me the results of a Binder Gauntlet run. Which file explains how the panel was arrived at, and what will I find in it?**

Open `report.md`. According to the Binder Gauntlet guide in Anthropic's anthropics/life-sciences repository, it is the written account of the binder design run and contains:

- the chosen binding site and the reasoning behind it
- the tools and settings used
- how many candidates were generated, screened and kept at each stage
- the places where the binder-gauntlet skill's checks changed a decision
- how the final panel was selected
- the numbers and what they measure
- a list of items to verify by hand

The per-design data sit separately, in `designs.csv`.